Giving Claude an extra tool, or withdrawing one, in the middle of a beta tool runner loop has three conditions. The model must support mid-conversation system messages and tool changes, the runner must have been created with the `inline-tools-2026-09-15` beta, and the platform must accept that beta. The helpers to call are then `add_tools()` and `remove_tools()`. Java uses the singular `addTool()` and `removeTool()`, C# and Go use `AddTools()` and `RemoveTools()`, and TypeScript and PHP use `addTools()` and `removeTools()`.